A Zendesk custom agent, a customer-built AI agent running on Claude, can handle incident triage, as an example in Anthropic's Zendesk case study shows. When a lot of similar tickets come in at once, the agent notices. It files a Jira issue, posts in Slack to let engineers know, and tells the affected customers the problem is being worked on. Once the fix ships, it closes all the related tickets and adds a note explaining what went wrong.